To have one report format or analysis framework apply in a standalone chat today and inside a Project tomorrow, a Claude user needs something that isn't confined to a single workspace. Context uploaded to a Project won't do it, since it exists only in that Project. Skills do: a skill is built one time, follows the user across all their work with Claude, and switches on by itself when referenced. The Code execution and file creation setting has to be enabled for Skills to run.